Code that reads results from the Claude API's beta advisor tool may find an error object in the `content` of an `advisor_tool_result` block. One cause is that the executor (the request's main model) went over the per-request limit on consulting the advisor (the planning model), a limit set with `max_uses` on the tool definition. In that case the object's `type` is `advisor_tool_result_error` and its `error_code` is `max_uses_exceeded`:

```json
{
  "type": "advisor_tool_result_error",
  "error_code": "max_uses_exceeded"
}
```